An event planner is organizing a conference and has split her Todoist list under headings for venue, catering and speakers. She also leaves short notes as vendors reply, and sometimes those notes need correcting. Her question is whether Claude can work with the headings and the notes as well as the tasks. The Todoist plugin for Claude, available in the Claude marketplace, includes tools for both. For comments, which hold her notes, it lists `add-comments`, `find-comments` and `update-comments`. For sections, which are her headings, it lists `add-sections` and `find-sections`. So the Todoist listing names three comment tools, for adding, finding and updating, and two section tools, for adding and finding. A corrected catering note corresponds to `update-comments`, and a new heading for transport corresponds to `add-sections`.